A real-estate listing generator signs in through its identity provider and gets an Anthropic token. Messages calls succeed, but a new feature that uses the Files endpoints gets HTTP 403.

The thing to inspect is the `oauth_scope` on the Workload Identity Federation rule, the rule evaluated when the provider's JWT is exchanged for an access token. That setting determines which Claude API endpoints the minted token can call, and a request outside the token's scope returns HTTP 403.

Five scopes exist: `workspace:developer`, `workspace:inference`, `workspace:manage_tunnels`, `org:admin` and `flagged_messages:read`. The response from `POST /v1/oauth/token` has a `scope` field showing which one the matched rule granted. In this case it reads `workspace:inference`, which covers Messages, Models and the OpenAI-compatible chat endpoint. Files access comes with `workspace:developer`, so the service needs a rule with that scope.